**`context.arguments` in MCP completion requests**

`context.arguments` is an optional object in the Model Context Protocol (MCP) `completion/complete` request. It maps argument names that are already resolved to their values. For prompts or URI templates with multiple arguments, clients should put previous completions there. These params complete `framework` after `language` was set (the required `_meta` fields are omitted):

```json
"params": {
  "ref": {"type": "ref/prompt", "name": "code_review"},
  "argument": {"name": "framework", "value": "fla"},
  "context": {"arguments": {"language": "python"}}
}
```

In this example the server's suggested values are `["flask"]`.